One large contract will decide whether a medical equipment seller makes her quarter. She cares about that single potential sale: where it stands, who is involved, and what has happened lately. She wonders whether the plugin her team is considering for Claude has anything built around an individual deal.

Backstory, the Claude marketplace plugin that connects Claude to a team's emails, meetings, calls, and CRM (customer relationship management) records, lists five tools named for opportunities, the sales term for a potential deal:

- `ask_sales_ai_about_opportunity`
- `get_opportunity_engaged_people`
- `get_opportunity_scorecard`
- `get_opportunity_status`
- `get_recent_opportunity_activity`

Three of the names line up with her questions. `get_opportunity_status` refers to status, `get_opportunity_engaged_people` to the people engaged, and `get_recent_opportunity_activity` to recent activity. The remaining two names refer to a scorecard and to asking a sales AI. Backstory's listing shows the names without descriptions.